**Q: Am I right that the Managed Agents version of the commerce-agents merchant agent never connects to my back-office systems directly?**

Yes. In that version from the anthropics/commerce-agents repository, your back-office systems stay behind an MCP (Model Context Protocol) server that you host. The Anthropic-hosted agent reaches the server over HTTPS, using a credential taken from a vault. It sees what the server returns on each call and nothing else.

Writes pass through the same server. It stages every change, meaning it records a proposal, and it applies a change only after the Managed Agents platform's approval prompt has been answered.